**Deciding when an agent's edits get reverted**

The decision to rewind files is left to your own logic in the Claude Agent SDK's "checkpoint before risky operations" pattern, which keeps the newest checkpoint UUID for an immediate rewind. You might revert after detecting an error, after validation fails, or because the user asked. The sample code marks this spot with an undefined name that you have to swap for a real check first: `yourRevertCondition` in TypeScript, `your_revert_condition` in Python. In the TypeScript version, `response` is the object returned by `query()`.

```typescript
if (yourRevertCondition && safeCheckpoint) {
  await response.rewindFiles(safeCheckpoint);
  break;
}
```